**Hook logs and state ending up on remote hosts**

*Q: My hook writes its log next to the script, inside the plugin's `hooks` folder. Does that log stay on my laptop when I use SSH remote sessions in Claude Desktop?*

A: No. When Claude Desktop copies the `hooks` directory to the host, files that a hook wrote there on the device, such as logs or state, go along. Whoever administers the host can read them. The copy remains for at least 30 days after it was last used, and it stays permanently if no session ever starts on that host again.

Point the hook's output somewhere outside the plugin's directory, for example `${CLAUDE_PLUGIN_DATA}`. To stop the copying itself, count only on the device's Claude Code managed settings.